The Model Context Protocol (MCP) Transports Working Group has a success criterion about consistency across transports. Adopted protocol behavior that is transport-agnostic, meaning not tied to one transport, must remain consistent across transports. Differences that are specific to a transport binding must be explicit, and they must be validated by implementation evidence and by the conformance scenarios that apply. The group contributes such scenarios, but the Conformance Testing project's maintainers own the conformance suite.